**Spend data freshness and scope in Claude analytics**

Spend data in usage analytics for Claude Team and Enterprise plans refreshes daily and has a one-day delay. The scope of the exported spend report, a CSV file, varies with the type of Enterprise plan. On usage-based Enterprise plans, it captures the organization's full usage. On seat-based Enterprise plans with usage credits enabled, it reflects only the spend that exceeds the seat allotment.